One-to-one video and audio interviews conducted by an AI can be set up from Claude through a marketplace plugin. In these interviews, the AI talks with each participant individually in a natural conversation that goes both ways. The interviewer is called Tracy, the company behind it is Qode, and the plugin is Tracy AI Interviewer, found at claude.com/marketplace/plugins/tracy-at-qode.